**I send `reasoning_effort` to Claude through the OpenAI SDK and no error comes back, so it must be taking effect. Correct?**

A successful response doesn't show that. Claude's OpenAI SDK compatibility layer ignores `reasoning_effort`, so changing its value does nothing. Apart from the documented cases that return a 400 error, such as `input_audio` content parts, most unsupported fields get similar treatment and are dropped without any error. Check a field's documented behavior before assuming it works. Thinking is handled separately and varies by model: on Claude 5 and later models and Claude Mythos Preview it is on by default, and you omit the `thinking` field.